The account rule for Claude Haiku 5.5's thinking blocks ties each block to the account that produced it, or to an account linked to that one. Claude Sonnet 5.5 follows the same rule. When a different account sends such a block, the block is dropped and the request still succeeds. On the Claude API and Google Cloud Vertex AI, a request with the beta header gets this report, and without the header the drop is silent:

```
{"type": "thinking_dropped", "reason": "organization_binding_mismatch", "path": ...}
```